SEP-2575, "Make MCP Stateless", is a Model Context Protocol (MCP) proposal created on 2025-06-18 that removes the initialization handshake. It attempts to preserve existing functionality and use cases, yet it describes itself as a fundamental, backward-incompatible change. As a consequence, it requires a new version of the protocol. The SEP has Final status and is kept as a historical record, so the current MCP specification and its changelog are the authority on present requirements.